**Two places seem to report fallbacks. Why both?**

*Reviewing a PR that inspects `response.content` and also `response.usage.iterations` on a `claude-fable-5-2` call. Looks redundant to me.*

They answer different questions, so keep both. On a Claude API request with the beta `fallbacks` parameter, a `fallback` block in `response.content` marks a switch point: you get one block for each model that ran and declined during this turn. An entry of type `fallback_message` in `response.usage.iterations` is the served-by signal, showing that a fallback model ran.

The difference matters on sticky turns. These carry no `fallback` block at all, so a content scan misses them and only `usage.iterations` covers them. Pair that usage signal with a `stop_reason` check, since the fallback model can itself refuse.